**We use Claude Models on Google Cloud (Anthropic managed). What do I need to pull token usage, and where do costs come from?**

For usage, you can call the usage endpoint of the legacy Usage and Cost API, `/v1/organizations/usage_report/messages`. It is the only endpoint of that API available on this platform. Send the request through the organization-level base URL and authenticate with Google Cloud credentials in place of an Admin API key. Among the predefined IAM roles, `roles/claude.admin` alone allows the call.

Costs need a different route, because `/v1/organizations/cost_report` isn't available there. Get cost data from the Usage and Cost Analytics API (beta), or read it on the **Cost** page in the Claude Console.